**We use prompt caching on the Claude API, and I've been tracking only `input_tokens` to see how full the context is. Cached tokens don't take up room, do they?**

They do take up room. With prompt caching, the input count in the response's `usage` field is split across three fields: `input_tokens`, `cache_read_input_tokens`, and `cache_creation_input_tokens`. All three count toward the context window, the total text the model can reference when responding.

Watching `input_tokens` alone leaves out the input reported in the two cache fields. The input side of the window is the sum:

```
input_tokens + cache_read_input_tokens + cache_creation_input_tokens
```

The output Claude generates for that turn occupies the window too, on top of this sum.